Residents ask a civic app what the town council decided last night. Its developer maintains a fragile scraper for agenda PDFs and notices that whole pages of boilerplate crowd Claude's context.

Two server tools on Claude Platform replace the scraper. The web search tool lets Claude search the web for current information, such as news of a vote. The web fetch tool gets the full content of web pages and PDF documents at given URLs, such as a posted agenda.

To keep answers tied to official sites, the developer adds web domain restrictions. These are lists of allowed or blocked domains that control which sites both tools can reach.

Dynamic filtering handles the boilerplate. Claude writes and runs code that filters search results, or fetched content, before that material reaches the context window.